Once a schema class has been written in Ruby, where does it go in the request? With the Claude Ruby SDK, structured outputs (answers that match a JSON schema) take their schema from a class inheriting from `Anthropic::BaseModel`. That class constant is handed to `client.messages.create` next to `model`, `max_tokens` and `messages`, under `output_config: { format: ... }`.

```ruby
class Bird < Anthropic::BaseModel
  required :name, String
  required :wingspan_cm, Float
end

message = client.messages.create(
  model: Anthropic::Model::CLAUDE_OPUS_5_6,
  max_tokens: 1024,
  messages: [{ role: "user", content: "Describe one seabird" }],
  output_config: { format: Bird }
)
```